**Does compaction spare the most recent messages?**

*Other summarizers I've built squeeze only the oldest half and leave recent turns alone. I assumed Claude's on-demand version does something similar.*

It doesn't select a portion. On-demand compaction, a beta feature of the Claude API that you trigger with `"compaction": {"type": "summarize"}` and the `compact-2026-09-04` header, covers the whole request. Every message you send, from the first to the latest, is summarized once, and the result comes back as a single `compaction` block.

On later requests you remove those messages and put the block first in `messages`. Claude then receives the summary in the position that the original messages occupied, with your next turn following it. If you send twelve messages in the compaction request, the block stands in for all twelve.